**Q: What are the rules for effort if I want thinking to stay off for a whole conversation?**

On some Claude models, turning thinking off with `"disabled"` or `"between_tools"` limits `output_config.effort` in two ways. Setting it to `xhigh` or `max` returns a 400 `invalid_request_error`. Changing it mid-conversation also returns a 400, like this:

```text
messages.N: output_config.effort 'low' differs from the 'high' in effect before it; effort cannot change when thinking is disabled on this model. Use effort 'high', or enable thinking.
```

The `messages.N:` prefix gives the position of the message that set the new level. As that example shows, lowering effort counts as a change. To keep thinking off on these models, choose one level, `high` or below, and hold it for every turn.